**Q: When a hook in Claude Code asks me for confirmation, how do I know where it came from? And where did the "finished" messages from async hooks go?**

Claude Code 2.1.75 addressed both points. When a hook requires confirmation, the permission prompt began displaying where that hook comes from: settings, a plugin or a skill. That tells you the hook's origin before you respond to the prompt.

The async hook completion messages were suppressed by default in the same release. They were not removed, and you can still see them in two ways: with the `--verbose` flag or in transcript mode.